# Design note: what AWS takes over on Claude Platform on AWS

For a team coming from the first-party Claude API, Claude Platform on AWS concentrates its differences in billing and authentication. Anthropic still operates the platform, and AWS handles identity and charges.

**The API surface stays familiar.** Endpoints follow the `/v1/{endpoint}` pattern, with the same request and response shapes as the first-party Claude API. Integration work covers a new base URL, a new authentication method, and the `anthropic-workspace-id` header on inference and resource requests. The Anthropic SDK offers a dedicated client class for the platform, currently in beta. Certain platform features differ and need a check during design.

**Human access starts in AWS.** Entry to the Claude Console is federated through AWS IAM. Plan an IAM role with the `aws-external-anthropic:AssumeConsole` permission for the people who need it. Having assumed the role, a person selects **Admin** or **Developer** on the AWS Console service page and clicks **Sign in**. The AWS Console then issues a JWT and redirects the browser to `platform.claude.com`. The first such sign-in provisions the Claude Console user just-in-time.

**The session is scoped and labeled.** A Claude Console session opened this way covers the Claude Platform on AWS organization. The **Account managed by AWS** indicator in the sidebar's bottom-left corner marks it, which helps people who also work in a first-party organization.

**Some controls remain in the Claude Console.** Teams set spend limits and request higher rate limits there. Organization membership belongs to AWS IAM, API keys are generated in the AWS Console, and billing goes through AWS Marketplace.